Marcus manages renewals for a data analytics vendor. He asks Claude to keep an eye on his customers but doesn't say which ones or which matter most.

Step 0 of the watchlist skill in the Common Room plugin settles that. Claude fetches the `Me` object and defines the watchlist as accounts, champions, or both. Accounts default to "My Segments" or the accounts the seller owns. Marcus could instead name a segment or a list of domains.

For ordering, the skill sorts by the lead score that the seller uses for accounts. Claude lists the available scores with objectType LeadScore. If it isn't obvious which one Marcus relies on, Claude asks once and then reuses the answer. The same score later sorts the hiring and news queries.